`permission_policy` is the attribute that holds a tool's permission policy in the `anthropic_beta_bedrock_agent` data source, which the Anthropic Terraform provider (in public beta) offers for a Managed Agents agent on Amazon Bedrock. It contains three read-only nested attributes: `always_allow`, `always_ask` and `auto`. The same three appear under `tools.agent_toolset_20260401.default_config`, `tools.custom`, `tools.mcp_toolset.configs` and `tools.mcp_toolset.default_config`.

```text
permission_policy
  always_allow  (Attributes)
  always_ask    (Attributes)
  auto          (Attributes)
```